**Q: I'm new to all this. My manager asked me to find "the right way" to get Claude running on AWS. I assumed Anthropic has one recommended setup that every company follows. Is that so?**

No. According to Anthropic's webinar "Enterprise Transformation with Claude on AWS: Paths to Production", there is no single path to running Claude on AWS. The webinar says the choice depends on three things: what your compliance team needs, what your engineers are already using, and how many people across your company need access.

Your answers to those questions are what you weigh against the four options the webinar walks through, which are Claude Platform on AWS, Claude on Amazon Bedrock, Claude Enterprise in AWS Marketplace, and Claude Desktop on Amazon Bedrock.